**Q: `output_format` or `output_config.format`? Two tutorials on Claude structured outputs disagree.**

Use `output_config.format`. When structured outputs left beta on the Claude API on January 29, 2026, the parameter moved:

```
before: output_format
after:  output_config.format
```

So `format` now sits inside `output_config`. A tutorial showing `output_format` reflects the beta, which had launched on November 14, 2025 with the `structured-outputs-2025-11-13` header. Existing beta users were allowed to continue using the beta header during a transition period. For new Claude API code, write `output_config.format` and leave the header out, since the January 29 release required none for Claude Sonnet 4.5, Claude Opus 4.5, and Claude Haiku 4.5.